**Will limiting extras cause an incomplete feature?**

A developer who tells Claude Fable 5.1 to leave things out might worry that requested behavior gets trimmed too. If a task lists four behaviors, all four are still required, each implemented completely; only work outside the request is restricted, such as fixing unrelated bugs or adding unneeded test files. That requirement appears as the closing statement of Anthropic's scope instruction, which says that it concerns extras only.